**Two groups with the same label**

Amara handles IT for a publishing house. While building a list of the company's Anthropic access groups in Terraform, she plans to use each group's label as the key, and she wonders whether two entries could collide.

They could. In the Anthropic Terraform provider (public beta), the `anthropic_beta_rbac_group` data source reads an RBAC (role-based access control) Group, and its read-only `name` attribute is a String holding the group's name. That name is documented as "Not uniqueness-enforced", so nothing guarantees that it belongs to only one group.

The same data source has a read-only `id` attribute, also a String, which is the ID of the RBAC Group. Amara keys her list on `id` and keeps `name` beside it as a label for the people who read the list.